Grafana Assistant, the AI assistant from Grafana Labs, operates as a sidebar directly within the Grafana interface. From there it provides contextual help wherever users are working. The assistant combines Claude's capabilities with two things particular to its setting: Grafana-specific best practices and a deep understanding of observability workflows, the tasks involved in analyzing monitoring data such as metrics and logs.